**How to start a migration with the Migration to AWS plugin**

These steps cover moving Google Cloud Platform (GCP) infrastructure to Amazon Web Services (AWS) with Migration to AWS, a plugin from the Claude plugin marketplace.

1. **Point the plugin at a project that contains Terraform files**, which carry the `.tf` extension. The first phase of the workflow, Discover, parses these files to inventory your GCP resources.

2. **Give it a prompt.** For a broad request, the listing suggests "Migrate my GCP infrastructure to AWS" or "Move off Google Cloud". To focus on cost, use "Estimate the cost of moving our Google Cloud setup to AWS". Narrower prompts name a service, as in "Migrate GKE to EKS" or "Migrate Cloud SQL to RDS".

3. **Answer its questions.** The second phase, Clarify, collects your migration requirements through a structured questionnaire. The plugin guides you interactively through each phase, and it asks about scope, compliance and budget before it produces architecture mappings and cost estimates.

4. **Stop and resume as needed.** Progress is kept across sessions in timestamped migration directories, so you can pick up from where you left off.

5. **Decide what to do with the generated data.** The plugin may create a `.migration` folder that holds comparison and migration execution data. You may delete it upon completion, or use it to migrate to AWS.